Reviewing a long, tangled file takes more than a one-line prompt, and a freelance web developer wants his Claude Code shortcut to hand that job to the dedicated reviewer bundled in his plugin.

The command-development skill in the plugin-dev plugin explains that a slash command, a Markdown prompt file that Claude executes when invoked, can launch a plugin agent for complex tasks. The command names the agent in its prompt:

```markdown
---
description: Deep code review
argument-hint: [file-path]
---

Initiate comprehensive review of @$1 using the code-reviewer agent.
```

In that line, `$1` is the first argument he types and `@` makes it a file reference. The skill attaches a condition: the agent must exist in the `plugin/agents/` directory. Claude then uses the Task tool to launch it. Before sharing the command, he confirms that the code-reviewer agent really is in that directory.